An agent deep into a cached Claude conversation might need a different effort level for its next step. Editing the request's effort value risks invalidating stored message blocks, and on some models cached tools and system content too. Sending the change in a message with `role: "system"` within `messages` avoids that, but only on models that support the capability, which is called per-message effort. A separate harmless edit is writing out the model's default for `output_config.effort`, since prompt caching treats that the same as leaving the field out.